Users of the CAIS platform who want access to the alternative investment products data made available on that platform have an entry for this purpose in Anthropic's Claude marketplace. The entry is called CAISey. It appears at claude.com/marketplace/plugins/caisey, and from that page it can be added to Claude.